A crossword publisher offers solvers a hint button: one clue goes to the Claude API and one hint comes back. The only eval on hand was inherited from an older product and consists of thirty-turn coaching conversations. The developer plans to choose the hint prompt with it.

Interaction shape limits what an eval can detect. A single-turn eval will not capture effects that appear only in long multi-turn or agentic settings, and the reverse holds too. These long conversations can miss effects that arise only in a lone request with no prior turns, which is exactly how the hint button works.

The developer should check the shape of the cases against production: one turn in the product, thirty in the eval. That mismatch is obvious, so it is named up front with any results, letting readers calibrate how far the scores transfer to the button.